Raúl, a help-desk technician, is setting up Claude Code on a batch of Windows machines behind a strict firewall. The CMD install command dies at the first step with `CRYPT_E_REVOCATION_OFFLINE`, and he wonders whether he will have to edit `install.cmd` by hand to patch every curl call inside it.

He only needs to change the one line he types. In a Command Prompt, he reruns the download with `--ssl-revoke-best-effort`:

```batch
curl --ssl-revoke-best-effort -fsSL https://claude.ai/install.cmd -o install.cmd && install.cmd && del install.cmd
```

The same fix covers `CRYPT_E_NO_REVOCATION_CHECK`. The Claude Code install script needs no editing: if its internal downloads run into either revocation error, it tries them again on its own with best-effort revocation checking. The flag therefore belongs only on the curl command that fetches `install.cmd`.